# Sessions, shells and the `/plugin` command in Claude Code

Claude Code installs plugins from marketplaces, which are catalogs of plugins. You can reach a marketplace from two places, a Claude Code session or your shell, and each place has its own syntax.

The first place is a running Claude Code session, which you start by running `claude`. There, `/plugin` is a command that opens an interactive panel. Typing `/plugins` or `/marketplace` opens the same panel. To install a specific plugin, type this at the Claude Code prompt:

```text
/plugin install <plugin>@<marketplace>
```

The second place is your shell. The `claude` binary can do the same install with no session running:

```shell
claude plugin install <plugin>@<marketplace>
```

Mixing the two produces a recognizable error. `/plugin` is not a program, so a shell that receives `/plugin install ...` reports that no file with that name exists. Zsh prints `zsh: no such file or directory: /plugin`, and Bash prints `bash: /plugin: No such file or directory`. You can recover in either direction: run `claude` and retype the same slash command in the session, or stay in the shell and use `claude plugin install <plugin>@<marketplace>`.

When a correctly placed command still fails, read the message for the stage that produced it, because that stage isn't always the command you ran. An install, for example, can fail because the marketplace it names is missing. That failure belongs to the step of adding a marketplace, even though it appeared while you were installing.